Anthropic's Marketing team built custom instructions that encode Anthropic's voice and style guidelines, so that Claude-generated content aligns with brand standards. Content creators on the team draft blog posts, social media campaigns and product announcements with Claude's assistance. Anthropic says they complete in hours what previously required days of iteration.